To hide the wait during long fermentation simulations, a brewery software team shows canned messages such as "still crunching" while the agent is blocked. Brewers would rather get real answers about their recipes. The app uses Claude Platform on AWS.

Async tools on the Messages API replace the canned text. The application answers the simulation call with a `tool_result` block whose `status` is `"running"` and declares the wait tool in `tools`. Claude can then call other tools and answer the brewer's next message until the outcome arrives.

Claude Platform on AWS supports async tools for 11 models: Claude Fable 5.2, 5.1 and 5; Claude Opus 5.6, 5.5, 5 and 4.8; Claude Sonnet 5.6, 5.5 and 5; and Claude Haiku 5.5. The team should confirm that its configured model is among them before changing the tool loop.